Hannah built an assistant that summarizes survey responses for a city library. The assistant announces that it saved the summary, yet the file is missing when she goes to fetch it. Her instructions never said which folder to use.

The location decides this in Claude Managed Agents. Anything the agent writes to `/mnt/session/outputs/` is persisted and surfaced through the Files API with `scope_id=<session_id>`. Files written elsewhere in the container are not persisted. Hannah fixes it by naming the folder in the agent's system prompt:

```
Write a single self-contained `report.html` to /mnt/session/outputs/
```

After the run, her Python code looks for the file by session. The Files API is a separate feature in beta, and using `scope_id` also requires the Managed Agents beta header:

```python
outputs = client.beta.files.list(
    scope_id=session.id, betas=["managed-agents-2026-04-01"]
)
```